`claude-opus-4-5@20251101` and `global.anthropic.claude-opus-4-5-20251101-v1:0` are the two platform-specific IDs of the deprecated Claude Opus 4.5.

```
# Claude Models on Google Cloud (Google managed)
claude-opus-4-5@20251101

# Amazon Bedrock (bedrock-runtime)
global.anthropic.claude-opus-4-5-20251101-v1:0
```

The first joins the date to the name with `@` rather than a hyphen. The second is a Bedrock-style ID, used with the InvokeModel and Converse APIs on the `bedrock-runtime` endpoint. Neither string matches the Claude API model ID, `claude-opus-4-5-20251101`.